# Architecture record: one computer-use layer for several Claude models

**Context.** A QA product drives desktop applications through Claude's computer tool and routes work to different models on the Claude API, Google Cloud and Amazon Bedrock.

**Findings.** The earlier tool types return a 400 in these combinations:

- Claude Opus 5.5 on the Claude API rejects `computer_20251124` with `'claude-opus-5-5' does not support tool types: computer_20251124.`, then `Did you mean one of` and a list of accepted types.
- Claude Sonnet 5.5 rejects `computer_20251124` on the Claude API and Google Cloud, while Bedrock continues to accept it.
- Claude Opus 5.6 and Claude Sonnet 5.6 reject `computer_20251124`, on Bedrock as well.
- Claude Haiku 5.5 rejects `computer_20250124` on the Claude API and Google Cloud.

**Decision 1.** For each combination that rejects the earlier tool, the layer emits the newer toolset. The Claude Opus 5.5 entry carries no `name` and no display size, and the request has no beta header for it:

```json
{"tools": [{"type": "computer_toolset_20260801"}]}
```

**Decision 2.** The layer does not force tool use on models that forbid it. `tool_choice: {type: "any"}` and `{type: "tool", name: ...}` return `tool_choice: type "tool" and "any" are not supported for this model.` on Claude Opus 5.6 and 5.5, Claude Sonnet 5.6 and 5.5, Claude Fable 5.2 and 5.1, and Claude Mythos 5.2 and 5.1. Token estimates through `count_tokens` and jobs sent through Batches hit the same error, so those paths follow the same rule and send `{type: "auto"}` with a prompt instruction.

**Decision 3.** Claude Haiku 5.5 requests never include a `fallbacks` list, since that model has no server-side fallback and answers with a 400. They also avoid per-message effort changes whenever thinking is off, which is another 400.